# Incident log: swapping a leaked connect token Secret on Helm

This example log follows an engineer who runs a Claude Enterprise MCP tunnel on Helm under the name `mcp-tunnel` and stores the connect token personally, without a secrets tool. An install with a different name uses that name in place of `mcp-tunnel`. The Owner has already revoked the leaked token and sent a new one.

**Entry 1.** Copied the current value of `tunnel.connectTokenSecret` from `values.yaml` into the incident notes. That Secret holds the leaked token.

**Entry 2.** Created a new Secret. The token was read silently and piped to `kubectl`, which printed the new Secret's name.

```bash
(
  printf 'Connect token: '; read -rs TOKEN; echo
  [ -n "$TOKEN" ] && printf %s "$TOKEN" |
    kubectl -n mcp-tunnel create secret generic "tunnel-connect-$(date +%Y%m%d%H%M)" \
      --from-file=connect-token=/dev/stdin
)
```

**Entry 3.** Set `tunnel.connectTokenSecret` to the printed name and applied the change. Told the team that the old name must not be set again and that rolling back to any revision naming it is off limits.

**Entry 4.** Waited until the last old pod was gone and every new pod was Ready. On Helm, Ready means the pod is connected to Anthropic.

**Entry 5.** Printed the connect token Secret that each pod reads:

```bash
kubectl -n mcp-tunnel get pods -l app.kubernetes.io/instance=mcp-tunnel,app.kubernetes.io/component=gateway \
  -o jsonpath='{..env[?(@.name=="TUNNEL_TOKEN")].valueFrom.secretKeyRef.name}'
```

The output held the new name and no other, which is the condition for continuing.

**Entry 6.** Deleted the Secret recorded in entry 1. Left the `mcp-tunnel` Secret in place, because that one is kept.